Choosing between "you can handle this" and "loop in" a more senior person requires knowing who signs off. Cases that may need it include a regulator inquiry, a DSAR (data subject access request) involving legal exemptions, a DPA (data processing agreement) position beyond the user's approval threshold, and a novel processing activity outside the PIA (privacy impact assessment) template. The user supplies a name, a role like GC, CPO or their boss, or the reply "I decide myself." Anthropic's privacy-legal plugin collects this in its cold-start interview, along with privacy headcount and whether an in-house or outside DPO (data protection officer) exists.